**Q: I just ran Step 4 of Anthropic's clinical-trial-protocol skill and I'm poking around the waypoints folder. Which files are new, and which ones did it only edit?**

Two files are new. The Step 4 subskill, defined in `04-protocol-operations.md` in the anthropics/life-sciences repository, creates `waypoints/04_protocol_operations.md`, which holds Sections 8-11 of the protocol, and `waypoints/02_sample_size_calculation.json`, which holds the sample size calculation results.

Two more files are updated rather than created: `waypoints/02_protocol_metadata.json` and `waypoints/intervention_metadata.json`. Both are edited to mark step 4 as complete, and the protocol metadata file also gains a `waypoint_files` object tracking the protocol section files. The files `waypoints/02_protocol_foundation.md` and `waypoints/03_protocol_intervention.md` already exist from Steps 2 and 3.